A staffing agency puts a connection pooler in front of the PostgreSQL server behind its résumé-sorting agents. During a Kubernetes restore of self-hosted Claude Managed Agents, the administrator scales everything to zero, yet PostgreSQL reports a database in use and won't rename it. The administrator's instinct is to reload the backup from scratch.

The fix is smaller. Open connections, such as a pooler's, can block the swap. Look at the connections that `pg_stat_activity` lists and close them. Then, still connected to the `postgres` database as a database administrator, rerun each of these statements that failed:

```sql
ALTER DATABASE <database> RENAME TO <database>_upgraded;
ALTER DATABASE <database>_restored RENAME TO <database>;
```

If only the second rename failed, that is the one to repeat. After both succeed, connect to `<database>` as `<role>`, the role in the connection string, and run `ANALYZE;`.